A property portfolio analyst has three subleases that colleagues already summarized in a layout everyone likes. She wants Claude's summaries of new documents to look similar.

Multi-shot summarization, also called few-shot, fits her case. It appends examples of summarized documents to the prompt, which can help Claude understand the desired result and add structure to its output. The Claude Cookbook guide "Summarization with Claude" uses 3 examples with `claude-sonnet-5-5` through the Anthropic Python SDK, and it leaves the request format essentially unchanged from the basic bullet-point approach:

```python
prompt = f"""Summarize the following text in bullet points. Focus on the main ideas and key details:
{text}
Do not preamble. Wrap your entire summary in <summary></summary> tags.
Use these examples for guidance in summarizing:
<example1>
<original1>
{document1}
</original1>
<summary1>
{sample1}
</summary1>
</example1>
<example2>
<original2>
{document2}
</original2>
<summary2>
{sample2}
</summary2>
</example2>
<example3>
<original3>
{document3}
</original3>
<summary3>
{sample3}
</summary3>
</example3>
"""
```

Each `document` variable holds an original sublease, and each `sample` variable holds its finished summary.